**Q: We want to pause artifacts in our Claude org for a while. I assume switching the setting off just blocks new ones and people keep what they already built, right?**

No, it reaches further than that. On Claude Team and Enterprise plans, turning Artifacts off in Organization settings > Artifacts locks everyone out of the organization's artifacts, even the people who made them. Nobody can open, edit, download or share one, and nobody can open an artifact to restart it. Shared links break too, including public links and links held by people invited by email, until you turn Artifacts on again.

Nothing is deleted. There are also exceptions: legacy artifacts and live artifacts keep working, along with links already shared to them or to chat or Cowork files.